Getting an extended spreadsheet back from Claude with formulas that actually work depends on one setting. Suppose a finance analyst uploads a revenue model and asks Claude to extend it through three more quarters. Claude can deliver that extended file with working formulas only when the analyst has enabled file creation in Claude's settings, so it is worth confirming before starting.